To estimate spend, a developer at a museum audio-guide company multiplies Claude token counts by prices typed into a spreadsheet. The sheet needs hand-editing whenever the team switches models.

The Usage and Cost Analytics API, in beta, reports both quantities directly. `GET /v1/organizations/analytics/usage` returns token counts by type. `GET /v1/organizations/analytics/cost` returns cost and accepts the same filters, dimensions, and time buckets, so one set of arguments can drive both. In the Python SDK, a row's dimensions are in `row.group`, and its metrics are in `row.usage` or `row.cost`, depending on the endpoint:

```python
import anthropic

client = anthropic.Anthropic()
query = dict(
    starting_at="2026-09-01T00:00:00Z",
    ending_at="2026-10-01T00:00:00Z",
    group_by=["model"],
)

for row in client.beta.organization.analytics.usage.list(**query):
    print(row.group.model, row.usage.total_tokens)

for row in client.beta.organization.analytics.cost.list(**query):
    print(row.group.model, row.cost.amount)
```

The SDK sends the required `anthropic-beta: analytics-usage-cost-2026-08-24` and `anthropic-version` headers itself. The printed `amount` is in cents.